# Design note: building the programmatic tool calling pattern in-house

**Context.** Programmatic tool calling lets Claude write code that calls tools as functions. Of its three implementation approaches, one is managed by Anthropic and two run on a developer's own infrastructure: client-side direct execution and self-managed sandboxed execution. This note assumes that the Anthropic-managed version does not fit the project and compares the other two.

**Option A: client-side direct execution.** The application gives Claude a code execution tool and describes the functions available in that environment. Claude calls the tool with code, and the application runs the code locally, where those functions are defined. Little re-architecting is needed, and the team fully controls the environment and the instructions. The risks are that untrusted code runs outside any sandbox and that tool calls can become vectors for code injection. This option is appropriate only if the application can safely run arbitrary code and the smallest implementation is the goal.

**Option B: self-managed sandboxed execution.** From Claude's side nothing differs from option A. The code, however, runs in a sandboxed container with security restrictions, such as no network egress. That restriction has a consequence: a tool that needs external resources requires a protocol for running its calls outside the sandbox. The team gains safe execution and complete control over the execution environment, and takes on a system that is complex to build and maintain, including the infrastructure and the inter-process communication.

**Decision rule.** Where security is critical, option B applies. Because Claude sees the same approach in both, the difference lies in where the code runs and how much the team must operate.